Updates are one of the places where performance management happens, according to a listing on the Claude marketplace, and three tools in that plugin carry the word in their names: `save-draft-update`, `get-current-update-draft` and `list-updates-for-employee`. Two of the names mention a draft and one mentions an employee. The plugin providing them is Lattice for Claude.